A plugin's components, grouped by kind, show up in Claude Code's JSON validation report from v2.1.326 under `provides`, which is `null` if the run can't list them. README suggestions arrive from v2.1.295 under `advice`, where `file` is the README, `message` is the advice and `installLine` is the line to paste. Results of the checks against Anthropic's directory come from v2.1.305 under `directory`; that value is `null` when no plugin was there to check and `--profile directory` was absent. All three are top-level fields written by `claude plugin validate --json`.